**Q: I've only just added Claude for Financial Advisors and honestly don't know where to begin. Is there something that helps with setup?**

There is a skill called `onboarding`, and its purpose is to welcome and set up a new user of Claude for Financial Advisors. It gets to know your firm, then learns about your day-to-day pain points and your tech stack, meaning the software tools you work with. It also walks you through connecting those tools. That step matters because the plugin's workflows in Claude Cowork draw live data from your firm's existing tools through third-party connectors.